**Where does per-request middleware land relative to the client's own?**

*My Anthropic Python SDK client already has a logging middleware. If I attach another middleware to just one call, does it go inside or outside the logger?*

Inside. Middleware is code that the SDK runs around an HTTP request, and middleware added for a single request is placed after whatever the client already has. Because earlier middleware wraps later middleware, the client's logger surrounds the addition.

```python
client = Anthropic(middleware=[logging_middleware])

message = client.with_middleware(timing_middleware).messages.create(
    model="claude-opus-5-6",
    max_tokens=1024,
    messages=[{"role": "user", "content": "Hello, Claude"}],
)
```

On this call, `logging_middleware` handles the outgoing request before `timing_middleware` does, and it handles the response after `timing_middleware` does. All the Anthropic SDKs follow this client-first placement with one exception, the C# SDK, where you supply a complete new handler list for the request.